`claudeCode.openSessionsInActiveGroup` is a VS Code setting added in Claude Code 2.1.335. It opens sessions from the session list in the active editor group instead of a new one. The release also changed how plan mode persists in VS Code: a session the user put in plan mode reopens in plan mode after a reload, after a restart, or from session history.